**Ruby SDK: how do I wait for a stream to finish?**

Call `until_done`. In the Anthropic Ruby SDK, `client.messages.stream` returns a `MessageStream`, and `MessageStream#until_done` blocks until that stream has been read to completion. The next line of your code runs only after the whole response has been read. In this example `anthropic` is the client:

```ruby
stream = anthropic.messages.stream(
  max_tokens: 1024,
  messages: [{role: :user, content: "Say hello there!"}],
  model: :"claude-sonnet-5-6"
)

stream.until_done
puts("stream finished")
```

Two related methods block in the same way and also hand back content: `accumulated_message` returns the accumulated `Message` object, and `accumulated_text` returns all `text` content blocks concatenated together.